Which threads in a Claude Managed Agents session can work on while their tool calls are open? When the session allows it, the answer is the primary thread, any subagents and the threads of workflow runs, whose waiting calls reach the session stream as they occur. The thread of an advisor is not on that list, and neither is the thread of an outcome evaluation. The session-level setting that the covered threads have in common is `async_tools`.